# Comparing Build Setups for a Zoom Windows SDK Project

Building against the Zoom Windows Meeting SDK involves two tool choices: where the `WIN32` symbol is defined, and which shell runs MSBuild, the Visual Studio build tool. The build-errors guide of the Zoom plugin for Claude (Anthropic's knowledge-work-plugins repository) covers both.

## Visual Studio or CMake

Either way, the guide requires `WIN32` in the project settings. The SDK wraps platform-specific methods in `#if defined(WIN32)`, and a project that lacks the symbol ends up missing required methods or declaring methods the interface does not have.

| Build system | Setting |
|---|---|
| Visual Studio `.vcxproj` | `<PreprocessorDefinitions>WIN32;_DEBUG;_CONSOLE;%(PreprocessorDefinitions)</PreprocessorDefinitions>` |
| CMake | `target_compile_definitions(YourTarget PRIVATE WIN32)` |

## Git bash or cmd.exe / PowerShell

Git bash needs a unix-style path with forward slashes for `MSBuild.exe`, and switches written with a double slash, because it reads a single `/p` as a path. The `.vcxproj` path accepts forward slashes or backslashes, and `//t:Rebuild` requests a clean rebuild.

```bash
"/c/Program Files (x86)/Microsoft Visual Studio/2022/BuildTools/MSBuild/Current/Bin/MSBuild.exe" \
  "C:\tempsdk\zoom-windows-sdk-sample\ZoomSDKSample.vcxproj" \
  //p:Configuration=Release //p:Platform=x64
```

From cmd.exe or PowerShell, ordinary Windows paths and single-slash switches apply:

```cmd
"C:\Program Files (x86)\Microsoft Visual Studio\2022\BuildTools\MSBuild\Current\Bin\MSBuild.exe" ^
  ZoomSDKSample.vcxproj /p:Configuration=Release /p:Platform=x64
```

Both commands build the Release configuration for x64 with the same Visual Studio 2022 BuildTools copy of MSBuild. They differ in how the executable path is spelled, in the number of slashes before each switch, and in the line-continuation character.